**Getting the link and title of a search hit**

An application that lists the pages found by the web search tool in the beta Claude Messages API can read each hit's address from `url` and its heading from `title`, both typed as strings. Every hit also includes the string `encrypted_content`. Only `page_age` is nullable, so code that displays it needs a path for a null value. These four fields belong to the `web_search_result` block, found in the array inside a `web_search_tool_result` content block of a `POST /v1/messages` response.